A solo founder keeps everything for his coffee subscription business in Google Drive and has connected nothing else. He wonders if one tool is enough for Claude to work out how his brand sounds.

Under the discover-brand skill of the Brand Voice plugin, a single connected platform triggers a warning, and discovery still proceeds. The message the skill gives Claude reads: "Only [platform] is connected. Discovery works best with 2+ platforms for cross-source validation. Results from a single platform will have lower confidence scores." Cross-source validation means checking material from one source against another, and the skill ties it to having two or more platforms. The founder can continue with Google Drive alone and accept lower confidence scores, or connect a second platform first.